**Can a supplier see how they ranked, or who else bid, from the claude-for-manufacturing records?**

No supplier sees any of it. The supplier-bid contract in the claude-for-manufacturing plugin defines two records, the supplier bid (one per supplier response) and the selection record (the buyer's decision), and it makes both of them internal. Nothing on either record goes to any supplier. The contract names three things in particular that stay inside: the prices, the other bidders' names and the ranking. The rule points to the plugin's `secret-config.md` file, under the heading *The outbound document check*.